Two candidate voices are in the running for a language-learning app, and the engineer choosing between them also wonders whether users could tell either one from a recorded person. He wants numbers that show how certain the result is.

The Woodstitch — Human TTS & Voice AI Evals plugin, in the Claude marketplace, offers four kinds of blind evaluation by paid human listeners for text-to-speech audio: pairwise preference, MOS, CMOS and human-vs-AI detection. Results come with confidence intervals. Pairwise preference addresses his first question, which of the two voices listeners favor. Human-vs-AI detection addresses his second, whether listeners can tell synthetic speech from a human. MOS and CMOS are the other two options on the list. The confidence intervals attached to the results give him a range around each figure, so he can see how much weight a difference between the voices can bear.